**Why a five-second wait is out of range**

To cut down on chatter, the developer of a veterinary clinic's scheduling assistant wants each check for new sessions to hang open for five seconds. The assistant uses Claude Managed Agents (beta, header `managed-agents-2026-04-01`) in a self-hosted environment, with a TypeScript loop built on `new WorkPoller()`, the helper that claims sessions from the work queue.

The setting involved is `blockMs` (Python: `block_ms`; Go: `BlockMs`), the number of milliseconds one poll waits for work before returning. It accepts only values from 1 to 999, so 5000 is not allowed. The default is already the longest wait, a 999ms long-poll. No retry code is needed either, since the helper polls again automatically after each return.

For the opposite behavior, a non-blocking check, pass `null` in TypeScript, `None` in Python or `param.Null[int64]()` in Go.